**When is plain code enough to grade a Claude app, with no judge model at all?**

When the output space is constrained: a number, a label from a closed set, structured data or a pass/fail result. There, a programmatic check measures the answer rather than the phrasing, and it is deterministic and free. Typical checks are:

- exact match
- contains-substring
- JSON validates against a schema
- classification label comes from a fixed set
- code compiles
- test passes

The limit is free-form prose. If a correct reply can be worded in many valid ways, a programmatic check turns brittle, and a model judge is the better grader. A sentiment label suits code; a paragraph explaining a refund policy suits a judge.